The audit checklist of Anthropic's eval-audit-and-sweep skill has a check called "Infra failures distinguished from model failures". It asks how an eval harness handles timeouts, out-of-memory kills, API or rate-limit errors, parsing errors on model output, responses truncated by the output-token cap, tool exceptions, sandbox crashes and a grader that failed to run. If any of these is silently scored as 0 or as "pass" and mixed with real answers, the headline number is contaminated. The result schema should have a separate status or error field, distinct from `passed=False`, so these failures can be filtered, counted and retried separately and the pass rate covers only scorable answers.